commerce-ui-tools is a skill in commerce-builder, the Claude Code plugin in the GitHub repository anthropics/commerce-agents. It describes the reference contract for presentation tools, the tools through which a commerce agent puts UI components on screen. Its topics are server-side enrichment, suggestion chips, the event stream, progressive rendering, the built-in components of the shopping and merchant roles, and adding a vertical component. Its description says to load it when building or reviewing how a commerce agent's output reaches a frontend.